**Worked example: building the message list for a second Claude API call in C#**

Suppose a program asks `claude-opus-5-6` for a SQL query, asks for a second one, and from that point wants every query commented. With the Anthropic C# SDK the work happens in one `List<MessageParam>`, which grows by three entries between the calls.

```csharp
using System;
using System.Collections.Generic;
using System.Linq;
using Anthropic;
using Anthropic.Models.Messages;

AnthropicClient client = new();

List<MessageParam> messages = [new UserMessageParam { Content = "Write a query that counts orders per day." }];
var first = await client.Messages.Create(new MessageCreateParams
{
    Model = "claude-opus-5-6", MaxTokens = 1024, System = "You are a SQL assistant.", Messages = messages,
});

messages.Add(new AssistantMessageParam { Content = first.Content.Select(b => new ContentBlockParam(b.Json)).ToList() });
messages.Add(new UserMessageParam { Content = "Now count them per month." });
messages.Add(new SystemMessageParam { Content = "From now on, comment every query." });

var second = await client.Messages.Create(new MessageCreateParams
{
    Model = "claude-opus-5-6", MaxTokens = 1024, System = "You are a SQL assistant.", Messages = messages,
});
Console.WriteLine(second.ID);
```

**Entry one: the earlier reply.** The first response returns to the conversation as an `AssistantMessageParam`. Each response block exposes its `Json`, and `new ContentBlockParam(b.Json)` turns that into a request block. `ToList()` collects the results for `Content`.

**Entry two: the next request.** An ordinary `UserMessageParam` carries the follow-up question.

**Entry three: the new instruction.** A `SystemMessageParam` inside `Messages` is a mid-conversation system message, meaning a system instruction placed among the turns. Its position is constrained: it comes directly after a user message, and it is either the final entry, as here, or has an assistant turn after it.

Notice that both calls pass the same `System` string. The top-level `System` parameter stays untouched when the new instruction is added. Code written against the SDK's beta path uses `BetaSystemMessageParam` for entry three.